**How do I put `cache_control` on a thinking block?**

You can't; the Claude API doesn't allow `cache_control`, the marker for a prompt cache breakpoint, on a thinking block. The block still gets cached when a breakpoint comes later in the prompt, because it is stored as part of the content ahead of that breakpoint:

```text
User:      What's the weather in Paris?
Assistant: [thinking 1] [tool_use]
User:      [tool_result, cache breakpoint]
```

Here the breakpoint on the tool result covers `thinking 1`. Expect the cached blocks in your usage: they count as input tokens each time they're read from the cache, although that reasoning isn't shown to you again.